**Do I have to send the picture in one message and my instructions in a second message? I'm copying the nutrition label example from the Claude Cookbook.**

No, the "Using vision with tools" recipe puts both in one user message. Its `content` is a list of blocks, with the image first and the text prompt after it. In Python, with the label already base64-encoded into `base64_string`:

```python
message_list = [
    {
        "role": "user",
        "content": [
            {
                "type": "image",
                "source": {"type": "base64", "media_type": "image/png", "data": base64_string},
            },
            {
                "type": "text",
                "text": "Please print the nutrition information from this nutrition label image.",
            },
        ],
    }
]
```

That one-item `message_list` is the entire conversation the recipe sends to the Claude API, with the picture and the request together.